`https://platform.claude.com/workspaces/default/agents/sessions/` followed by a session ID is the address of that session's trace in Claude Managed Agents (beta). The `default` segment applies to API keys in the Default workspace. When the key belongs to another workspace, `default` must be replaced with your workspace ID. In the Java SDK, the session ID is available from `session.id()` on the object that `client.beta().sessions().create` returns.

```java
System.out.println("Trace: https://platform.claude.com/workspaces/default/agents/sessions/" + session.id());
```